**Finding out what changed when cache reads fall**

Sometimes `cache_read_input_tokens` falls in a cached conversation and none of the usual causes (an edited earlier message, a gap over five minutes, 20 or more new content blocks) is evident. On the Claude API, a response can name what differs from the prior request, whether the messages, the tools, the system prompt or the model. For that, each request passes the preceding response's id, with null used on turn one, as in this Python argument:

```python
diagnostics={"previous_message_id": previous_response.id}
```

The feature behind this `diagnostics` field is called cache diagnostics.